# Design note: deployment names for Claude for Outlook on Foundry direct

Foundry direct is the connection path in which the Claude for M365 add-ins call an organization's Microsoft Foundry resource themselves. Several Outlook behaviors on this path follow from how deployments are named and when they are discovered.

**Keep default names.** To connect at all, the resource Model catalog needs at least one Claude model deployed under its default deployment name, such as `claude-opus-4-8`. Without one, expect an error that usually starts with "No Claude model" or "Model unavailable".

**A custom name hides a supported model.** Outlook needs Claude Opus 4.7 or later, or Claude Sonnet 5 or later, and it takes the family and version from the ID. A supported model deployed under a non-default name doesn't count, and if no accepted ID remains, Outlook shows no model menu.

**The error can reveal a rejected list.** On this path, Outlook's list of model IDs consists of the default-named deployments. When it accepts none, a 400, 401, or 403 error can add a sentence saying that Claude for Outlook "needs Opus 4.7 or later, or Sonnet 5 or later", and those three plus 404 can include a Learn more link to Model availability. The same cause is possible with neither present.

**The menu is a snapshot.** It reflects what the add-in found when the user signed in. A deployment removed afterward stays listed until that user signs in again.

**A visible menu doesn't guarantee a working model.** The selected model can fail while the menu is showing. Those errors begin with the same text but omit the added sentence and the link. If the menu has more than one model, a 404 closes with "or choose another in the model menu." The user should select a different model.